With back-to-back reviews for two families on her calendar, a senior advisor asks Claude for both households' alternative investments and for one fund's redemption terms. Afterward she expects a single conversation in her history with CAISey, CAIS's assistant, and asks why the plugin is set up to make several.

The CAISey rules in Anthropic's Claude for Financial Advisors plugin, written in `providers/cais/ask-caisey.md`, keep one subject per thread. A question about another household goes in a new thread, and so does a question about a fund with no client named. Her request has three subjects, so the rules call for three threads: one for each household and one for the fund's redemption terms. A follow-up about the first household's positions, by contrast, stays in that household's thread, and a later answer there is expected to keep that thread's household.